**Q: What does the hiring-review skill check in the text of the offer letter itself?**

Step 5 of the hiring-review skill in Anthropic's employment-legal plugin gives Claude a checklist for the letter. For US hires only, at-will language should be present and not undermined elsewhere. Contingencies should be clear: background check, reference, and the I-9 if the hire is in the US, or right-to-work verification for the applicable jurisdiction. The letter should state the start date, title, salary and reporting structure. Any equity terms should be consistent with the plan. There should be an integration clause, so that the letter is the whole deal. Non-US letters are also checked for statutory minimum notice, required written-statement particulars and a compliant probation period.